**Scenario: an alert fires after the setup token was already revoked**

An operator on a Claude Enterprise MCP tunnel receives a Compliance API alert for `tunnel_certificate_added`. The team's alerts cover five activities:

```
tunnel_certificate_added
tunnel_certificate_revoked
tunnel_token_minted
tunnel_token_revoked
tunnel_archived
```

The first two record a certificate authority (CA) being added or revoked. The next two record a connect token or setup token being created or revoked, and the last records an archived tunnel.

Looking back through the activity, the operator finds that a setup token was created and later revoked. A colleague suggests closing the alert because the token is gone. The operator declines: revoking the token that added a CA leaves the CA trusted, and only an Owner's revocation of the CA ends that trust.

Nobody on the team recognizes the new CA, so the operator brings in an Owner and they follow the procedure "Revoke an unused certificate". Its first job is to rule out an old CA that one of the installs still serves. No install accounts for this CA, and the Owner revokes it.

The work continues after the revocation. A CA that remains unexplained after that check calls for the response to a compromised MCP tunnel, whether or not the Owner has revoked it. The operator starts that response and notifies the Anthropic account team, which the organization is responsible for doing when it suspects a compromise.

The team also keeps its scheduled manual check of the tunnel's CAs, because alerts alone aren't enough.